# The Research Summary of the Clinical Trial Protocol Skill

The Research Only mode of Anthropic's clinical-trial-protocol-skill, part of the anthropics/life-sciences repository, ends in a single readable document, `waypoints/research_summary.md`. The skill has Claude write this formatted markdown file once Step 1 has completed. Its inputs are `waypoints/intervention_metadata.json` for details of the device or drug and `waypoints/01_clinical_research_summary.json` for what the research found.

A template fixes the structure at seven sections, in this order: Intervention Overview, Similar Clinical Trials, FDA Regulatory Pathway, FDA Guidance Documents, Study Design Recommendations, Key Insights and Recommendations, and Next Steps. The first records the intervention's type, indication, description and mechanism of action. The second lists the top 5-10 similar trials, each with its NCT ID, title, phase, status and key findings.

Two of the later sections carry recommendations in labeled fields:

```markdown
## FDA Regulatory Pathway
- **Recommended Pathway:** [510(k), PMA, De Novo, IND, NDA, BLA, etc.]
- **Regulatory Basis:** [Rationale for pathway selection]
- **Key Requirements:** [Major regulatory considerations]

## Study Design Recommendations
- **Suggested Study Type:** [RCT, single-arm, etc.]
- **Phase Recommendation:** [Phase 1, 2, 3, etc.]
- **Primary Endpoint Suggestions:** [Based on similar trials]
- **Sample Size Considerations:** [Preliminary thoughts]
```

The pathway section pairs its recommendation with a rationale and the key requirements. In the design section, the endpoint suggestions are grounded in similar trials, and the sample size considerations are preliminary. In the full template, FDA Guidance Documents sits between these two sections.